**Briefing: telemetry destinations in Anthropic Terraform provider 0.2.0 to 0.4.0**

Three consecutive releases of the public beta provider touched telemetry destinations.

**Object attributes (0.2.0, 2026-12-15).** `state.disabled.reason` on `anthropic_beta_telemetry_destination` went from a string to an object. It is read-only, like `paused_reason.error.error` on `anthropic_beta_deployment` and `attachment` on `anthropic_external_key`, which changed with it, so only expressions that read it are affected. On the beta telemetry data sources, `workspaces` changed too.

**Removed fields (0.3.0, 2026-12-16, breaking).** The beta resource now matches the fields of the generally available API and sends no beta value by default. Read `last_error`, `last_error_at` and `last_success_at` under `delivery_health.traces`, no longer directly under `delivery_health`. A delete response from the API carries `telemetry_destination_id` instead of `id`.

**New type (0.3.0).** `anthropic_telemetry_destination` and its data sources were added, and the beta type stays available. Switching while keeping the destination takes a new type in the block and its references, removal of `betas`, and a `moved` block from the old address to the new one (Terraform 1.8 or later). Skipping that block makes Terraform plan to destroy the destination and create another.

**Google Cloud (0.4.0, 2026-12-18).** Both telemetry destination types, `anthropic_workspace`, `anthropic_beta_workspace` and their data sources work with `platform = "google_cloud"`. The release also added `none` to a Workspace's `safeguards_storage`, for zero data retention.

**Plan warnings (0.4.0).** A plan warns when a change makes a telemetry destination cover every AWS Region. It also warns when a change exports prompts and responses from all workspaces, may send them to a new host, turns off the Compliance API, clears `enabled` on a Claude Tag channel or workspace, or leaves a scheduled deployment with no budget. Runs that passed before still pass.